**Q: I keep seeing references to the "Claude Community." What is it supposed to be?**

Anthropic presents the Claude Community as a place "where problem solvers think together." Its invitation on claude.com asks people to get involved for three purposes: to share solutions, to help each other, and to push the boundaries of what's possible with AI.

Taking part can mean several things. There are Claude Community Events hosted around the world by Claude Community Ambassadors, a Claude Campus Program for student-driven AI initiatives, the Claude Discord for connecting with other builders online, and a way to share projects built with Claude so that they can be considered for a feature on Claude's social channels or marketing.